**Sending Claude Code traffic through a required proxy server**

Security monitoring, compliance, and network policy enforcement are the reasons an organization may insist that every outbound connection pass through a proxy server. Claude Code can work under that requirement by routing its traffic over an HTTP/HTTPS proxy. The configuration is called a corporate proxy, and you turn it on by setting either the `HTTPS_PROXY` or the `HTTP_PROXY` environment variable.